**Ad placements compared: sizes and limits in the ad-manager skill**

A placement is the spot where an ad appears, such as a feed or a story. The ad copy reference in the ad-manager skill of Anthropic's Small Business plugin lists four sizes worth having on hand.

| Placement | Size |
|---|---|
| Feed, square | 1080 x 1080 |
| Feed, portrait | 1080 x 1350 |
| Stories and Reels, TikTok | 1080 x 1920 |
| Right column and misc | 1200 x 628 |

The four do not carry equal weight. Claude is told to generate the square and the vertical at minimum. By the skill's account, vertical placements are where most of the cheap impressions live, and stretching a square image to fill a vertical slot looks like a mistake.

How the visual is delivered depends on Canva. With Canva connected, Claude generates the asset. Without it, Claude writes a creative brief for the owner or their designer, and that brief stands as complete work. The skill's sample brief specifies its sizes this way:

```
Format:       Square 1080x1080 for feed, 1080x1920 for stories
Deliverables: Both sizes, PNG
```

Two other limits apply broadly. Body copy stays under 40 words on most placements, since the audience is scrolling. On most platforms, the skill warns, personal attributes, health claims and before-and-after imagery are restricted, and having an ad rejected wastes days.